Before launch, a drone-survey company audits the config that lets GitHub Actions jobs call its site-report agents. GitHub Actions signs tokens for every customer under one issuer URL, so on a self-hosted Claude Managed Agents server only the `roles` entries keep outsiders out. The issuer entry should contain something like this, with the company's own value in place of the example number:

```yaml
groups_claim: repository_owner_id
roles:
  - group: "1234567"
    role: user
```

The audit checks that every `group` is a quoted value held only by the company's callers, that none contains `*` or `?`, that all other `roles` entries are deleted, and that `default_role` isn't set.

One case changes the audit. If the company's own authorization service replaces the built-in roles, the server doesn't read `roles`, and that service must refuse outsiders.